Two mistakes in handling resent reasoning each earn a 400 error from the Claude API. The first is filing Claude's reasoning under the wrong speaker, for example by copying a thinking block into a `user` message next to a follow-up question. The second often comes from code that marks the blocks of a message without checking their type: if the marked block is a thinking block, the request is rejected. The field that causes that second failure is `cache_control`.